**Finding the missing way to teach Claude by example**

Every Friday, a school office assistant downloads the same attendance report through the same series of clicks. She once taught Claude a routine like this by performing it herself, but the button she used has vanished from the panel in her browser.

She is looking for recorded workflows in Claude in Chrome, the browser extension for paid Claude plans. They are available in the classic side panel only, and recording isn't offered when the side panel runs as a Claude Cowork session. She can go back at any time:

1. Open the side panel in Chrome.
2. Click the three dots in the upper right corner.
3. Select "Switch back to classic."

In the classic panel she clicks the record icon, performs the steps, stops recording, and saves the workflow as a shortcut.